**Planning around the billing gap when replacing a refresh token**

Between the unlink and a successful new code exchange, nothing bills through a customer's connection. That gap is the reason to fix a time beforehand with an Admin or Billing person in the customer's organization. At that time, unlink the customer if their profile still shows **Linked**, and send them to approve using the existing profile and an unchanged scope that includes `offline_access`. Save the new `connection_id` and OAuth tokens over the old values, and **Linked** appears again. This is relinking in Linked billing (Claude Platform OAuth, beta) for a connection that has a refresh token.